Which options should an engineer pick when the AWS KMS wizard asks about key type, usage and regionality? A developer behind a recipe-recommendation app faces that screen while making a key to encrypt a Claude Platform on AWS workspace.

For customer-managed encryption keys (CMEK) on Claude Platform on AWS, open the AWS KMS console, switch to the workspace's region, go to **Customer managed keys** and click **Create key**. On the Configure key step, confirm four selections:

* **Key type:** Symmetric
* **Key usage:** Encrypt and decrypt
* **Advanced options > Key material origin:** KMS
* **Advanced options > Regionality:** Single-Region key

Regionality matters later, since Anthropic rejects multi-Region keys when you add one in the Claude Console. Click **Next**, enter an **Alias** such as `anthropic-cmek` on the Add labels step, and click **Next** again.